Content capture settings decide which content Cowork's OpenTelemetry events carry in addition to metadata. There are five categories in total. Three of them are `userPrompts`, which adds user prompt text; `assistantResponses`, which adds model response text; and `toolDetails`, which adds the arguments a tool was called with plus related details. One exception applies: on Claude Desktop version 1.17377 or later, events carrying prompt text also carry response text by default. Cowork monitoring requires a Team or Enterprise plan.